Skipping both buffering and JSON validation while Claude streams the parameters of a tool call became an option on the Claude API on June 11, 2025. The capability arrived as a beta feature, and developers opted in by sending the beta header `fine-grained-tool-streaming-2025-05-14`. Anthropic named it fine-grained tool streaming, and its scope was tool use parameters specifically.